On a travel site's backend, Fatima's Python service asks Claude on Google Cloud's Vertex AI for packing tips. The numbered lists sometimes overflow the card that displays them, and the replies end in a different place each time.

Stop sequences suit this job. They are strings passed as a list in the `stop_sequences` parameter, and Claude ends its response as soon as it generates one. The Claude Academy course on Claude with Google Cloud's Vertex AI presents them as a way to control a response's length or endpoint, and names four particularly good uses:

- limiting list lengths
- stopping at specific markers or delimiters
- creating consistent output formats
- preventing overly long responses

To cap a numbered list at five tips, Fatima sends `stop_sequences=["6."]`. If Claude generates "6.", it stops there and returns the text written before it.